A genealogy app has a script that walks through its research agent's saved notes, one family branch at a time. The script's author is changing a beta header and fears that the results will come back shuffled or filtered differently.

The notes sit in a Claude Managed Agents memory store (beta), and the script calls:

```
GET /v1/memory_stores/{memory_store_id}/memories
```

This endpoint behaves the same under `managed-agents-2026-04-01` and `agent-memory-2026-07-22`. Results arrive in a stable order that the server defines, and the `path_prefix` and `depth` parameters apply the same way under either header. The script's listing logic can stay as it is.

One caution holds during the switch: the old header must be replaced, because sending both on a memory store request returns a `400` error. On Amazon Bedrock, `agent-memory-2026-07-22` should not be sent at all.